Three steps put an access token for your MCP server in the hands of an agent from Claude Managed Agents: Anthropic posts a signed JWT about the agent to your token endpoint, your OAuth authorization server verifies it, and the server replies with a token. Setting up that verification falls to you, the operator of the MCP server and its authorization server. Because the agent authenticates as itself, the token rests on its own identity. The signed JWT in this exchange is called a workload authorization grant (beta, by request).